The guideline-generation skill of Tribe AI's Brand Voice plugin for Claude Cowork hands its inputs to two agents according to type. Documents go to the document-analysis agent for heavy parsing, which extracts voice attributes, messaging themes, terminology, tone guidance and examples. Transcripts go to the conversation-analysis agent for pattern recognition, which extracts implicit voice attributes, successful language patterns, tone by context and anti-patterns.